Four kinds of document each come with both a create tool and a finalize tool: the employment contract (`create_arbeitsvertrag`, `finalize_arbeitsvertrag`), the loan contract (`create_darlehensvertrag`, `finalize_darlehensvertrag`), the management contract (`create_managementvertrag`, `finalize_managementvertrag`) and the shareholder resolution (`create_gesellschafterbeschluss`, `finalize_gesellschafterbeschluss`). All eight appear in the tool list of Legistry, the Claude marketplace connector for German GmbH and UG companies.